**Q: If I'm reading it right, in the new Claude Projects beta I write the instructions one time and all the threads get them. Correct?**

That's right. The new Claude Projects, in beta on Team and Enterprise plans as of November 30, 2026, has Claude split related work into threads that run in parallel. You set the project's instructions once, and each thread in that project begins with them. Anthropic's changelog puts it this way: "Set the project's instructions once, and every thread starts with them." If Claude starts three threads from one request in a project, all three start with the same project instructions.